A graduate student automating her lab's data pipeline wants her script to react differently to different Claude API beta failures. She is looking for a dependable value to compare against.

The Claude API's Beta reference gives her one. It defines a set of error details objects, and each carries an `error_code` field fixed to a single string that identifies the error. `BetaCMEKNotRuledOutErrorDetails`, for instance, always has this value:

```json
{"error_code": "cmek_not_ruled_out"}
```

`BetaStorageInUseErrorDetails` always has this one:

```json
{"error_code": "storage_in_use"}
```

Because the string is fixed for each object type, reading `error_code` tells her which error she has. Her script compares that field with exact strings such as `"storage_in_use"` and sends each match to its own handling step.